**Sending someone straight to one tab**

A dashboard that Claude Code published to claude.ai might be split into tabs or sections, and you may want a link that goes directly to just one of them. Ask Claude for it, with a request such as "Give me a link to each tab of the deploy failures dashboard." What comes back for each view is the address of the artifact (the published interactive page) followed by an anchor such as `#overview`.